An internal prompt playground at a marketing agency has a free-text box for the model name, and copywriters keep mistyping it. The developer who maintains the tool decides to replace the box with a dropdown and needs the exact identifiers.

The playground sends its requests through the Messages API, which supports these models:

```
claude-fable-5-2
claude-mythos-5-2
claude-fable-5-1
claude-mythos-5-1
claude-fable-5
claude-mythos-5
claude-mythos-preview
claude-opus-5-6
claude-opus-5-5
claude-opus-5
claude-sonnet-5-6
claude-sonnet-5-5
claude-sonnet-5
claude-haiku-5-5
claude-haiku-4-5-20251001
claude-opus-4-8
claude-opus-4-7
claude-opus-4-6
claude-sonnet-4-6
claude-opus-4-5-20251101
```

The chosen value goes into the request's `model` parameter. Only two identifiers end in a date, `claude-haiku-4-5-20251001` and `claude-opus-4-5-20251101`, so the dropdown should store each string exactly as written instead of building names from a pattern. Claude Opus 4.5 is deprecated on Anthropic-operated platforms, which is worth flagging beside that entry.